**Honestly, a fixed charter template sounds like paperwork. What is MCP hoping to get out of making every group use it?**

SEP-2149, the Final MCP process proposal created 2025-01-15 that introduced the template for Working Groups and Interest Groups, gives four reasons for standardizing. It ensures that all groups address the critical governance questions. It makes any group's operations easier for community members to understand. It reduces the overhead of forming a new group. It also creates accountability through explicit documentation.

On the paperwork point, the charter only captures information specific to your group, since the shared governance rules apply automatically without being repeated.